**`status: terminated` on a Managed Agents advisor thread**

A `status` of `terminated` on an advisor thread in Claude Managed Agents (beta `managed-agents-2026-04-01`) is what a completed consultation looks like. The advisor is the more capable model in the agent's `multiagent` roster, and each consultation with it is a fresh thread that terminates itself when it delivers its advice. Termination does not remove the thread. It stays retrievable afterward, so its `usage` can still be read after the working model has moved on.